**Question:** We host an MCP server for our SaaS app and the code is closed. I assumed everything in Claude's directory needs a public GitHub repo. Are we shut out?

**Answer:** The repository requirement applies to plugin bundles, not to your case. Anthropic's directory also accepts an MCP connector submission, which is one remote MCP server that people connect to in order to reach your app or data. You submit it by the server's URL, with no repository needed, and it's listed as a connector that people connect to from the directory. In the developer portal at claude.ai/directory/manage, select **Submit new** and choose **MCP connector**. You need a paid Claude plan, and Anthropic checks the submission before listing it.